**Q: Deno user here. What's the import line for calling Claude through Google Vertex AI?**

In Deno, the Anthropic SDK for Google Vertex is imported with an `npm:` prefix in front of the package name:

```js
import { AnthropicVertex } from "npm:@anthropic-ai/vertex-sdk";
```

This requires Deno v1.28.0 or higher, so check your version first. The package is `@anthropic-ai/vertex-sdk`, the TypeScript/JavaScript library that provides access to the Claude API via Google Vertex AI, and `AnthropicVertex` is its client class. If you copy an example that imports from `'@anthropic-ai/vertex-sdk'` with no prefix, change that specifier to `"npm:@anthropic-ai/vertex-sdk"` for Deno.